**What stays behind on the old computer after a Claude Desktop move**

A new computer doesn't inherit your sign-ins, their tokens, your connectors, or tool permissions like **Always allow** when you move Claude Desktop data in Claude for Government. Projects arrive without their descriptions, links, or hidden files, `.env` being one example. For a folder you added to a project or task, the path comes over but the folder itself doesn't. None of these items goes into the export zip file.